**`report.html` from `claude plugin eval`**

`report.html` is the HTML report that Claude Code's `claude plugin eval` command writes after scoring a plugin against its test cases. It is one self-contained file and makes no external requests. Because nothing has to be fetched for it to display, you can open it straight from disk or attach it to a CI job for others to look at.